**Q: Who can get 1Password for Claude? Free plan? Windows?**

Neither of those qualifies. 1Password for Claude, which lets Claude sign in to sites with logins stored in 1Password, is a beta for paid Claude plans: Pro, Max, Ultra, Team and Enterprise. It runs with Claude Desktop on macOS, and Claude in Chrome is required too.

On the 1Password side, customers on individual, family and business plans can all use it. People on a Claude Team or Enterprise plan should know that the integration starts out switched off for their organization, so an Owner has to turn it on first.